**Why the assignment language comes first in `ip-clause-review`**

The `ip-clause-review` skill belongs to the `ip-legal` plugin in Anthropic's claude-for-legal repository. It reviews the intellectual property (IP) clauses of an agreement and produces a draft memo for attorney review. Step 2 of its workflow, the assignment gap check, is labeled highest priority. It applies whenever the company should be receiving an assignment of the counterparty's IP in work product: an employment agreement, a consulting agreement, a statement of work (SOW), a work-for-hire contract, or anything else of that kind. For these documents the skill tells Claude to check the assignment language first.

Five elements are examined: present-tense assignment wording, the scope of the assignment, a moral rights waiver, a further assurances clause, and the pre-existing IP carveout. When any of the five is missing or weak, the skill directs Claude to flag it at the top of the memo, rate it 🔴 or 🟠, and propose a specific redline.

Tense is the first element. The skill looks for "hereby assigns" or "hereby irrevocably assigns and agrees to assign". It treats a bare "agrees to assign" as a promise to assign, not an assignment, and notes that a second document can be required to perfect it.

Scope is a question of reach. An assignment may cover all IP created in the course of the engagement, only IP related to the company's business, or only IP created using company resources. The skill counts a narrow scope as a gap if the work product is expected to range broadly. The carveout raises the related question of what the counterparty excludes from the assignment, and the skill asks whether that list of exclusions is specific or open-ended.